An engineer on a game studio's tools team wants to describe changes to what an agent may do: grant a tool, withdraw a rule, open up a folder. He has invented his own ad hoc objects for each change and keeps forgetting to record where the change should apply.

The TypeScript Claude Agent SDK defines `PermissionUpdate` for operations that update permissions. It is a union of six variants, selected by the `type` field:

- `addRules`
- `replaceRules`
- `removeRules`
- `setMode`
- `addDirectories`
- `removeDirectories`

All six require a `destination` of type `PermissionUpdateDestination`, which is one of `"userSettings"`, `"projectSettings"`, `"localSettings"`, `"session"` or `"cliArg"`.

```typescript
const update: PermissionUpdate = {
  type: "addDirectories",
  directories: ["/work/assets"],
  destination: "session",
};
```

With the object typed as `PermissionUpdate`, the compiler flags an operation that has no `destination`.